**Auto-approve everything pending, Python, Managed Agents. Shortest way?**

Watch the event stream for `session.status_idle`. In Claude Managed Agents (beta), a `stop_reason.type` of `requires_action` means calls are waiting on you, and `stop_reason.event_ids` lists them. Allow each one, and leave the loop on `end_turn`:

```python
with client.beta.sessions.events.stream(session.id) as stream:
    for event in stream:
        if event.type == "session.status_idle" and (stop_reason := event.stop_reason):
            match stop_reason.type:
                case "requires_action":
                    for event_id in stop_reason.event_ids:
                        client.beta.sessions.events.send(
                            session.id,
                            events=[
                                {
                                    "type": "user.tool_confirmation",
                                    "tool_use_id": event_id,
                                    "result": "allow",
                                },
                            ],
                        )
                case "end_turn":
                    break
```

Two conditions apply. The session must have no custom tools, and it must not run in a self-hosted sandbox. If either condition fails, don't use this pattern.